**Q: My load balancer already sends X-Forwarded headers. Can Claude apps gateway work out its own sign-in URL from those so I can skip `public_url`?**

No. Claude apps gateway never uses `X-Forwarded-*` headers for this. It builds the `redirect_uri` for your identity provider (IdP) and its discovery document solely from `listen.public_url` in `gateway.yaml`. The field holds the gateway's external `https://` origin, and it is required whenever the gateway binds to a non-loopback address. The AWS example binds to `0.0.0.0`, so it sets the field:

```yaml
listen:
  host: 0.0.0.0
  port: 8080
  public_url: https://claude-gateway.internal.example.com
```

Replace the hostname with your own. In the Okta example, the registered redirect URI has the form `https://<gateway-host>/oauth/callback`.